At a news publisher, a headline-drafting agent must call models through a corporate proxy that accepts Claude API requests but uses its own model names, such as `corp-claude-opus`. The developer copied a colleague's settings for a Bedrock-style proxy and is unsure where the `{model}` placeholder should go in the address.

It goes nowhere. On a self-hosted Claude Managed Agents server, this proxy fits `inference.provider: gateway` with `format: anthropic-messages`. In that format, `inference.gateway.url` is the whole URL of the gateway's Messages route, with no `{model}`:

```yaml
inference:
  provider: gateway
  gateway:
    url: "https://llm-gateway.example.com/v1/messages"
    format: anthropic-messages
    model_map:
      claude-opus-5-6: "corp-claude-opus"
      claude-sonnet-5: "corp-claude-sonnet"
```

The `model_map` entries translate the Claude API IDs that agents name into the gateway's own IDs. The gateway's credential is configured separately, in the `inference.credentials` block.